**I typed a correction while Claude Code was still busy, and the edits after it went badly. The rewind menu marks my message "No code restore". How do I get rid of those edits?**

Go back to the start of the turn instead. Run `/rewind`, select the prompt that started the turn, and choose **Restore code** to revert files while keeping the conversation, or **Restore code and conversation** to revert both.

Expect to lose more than the bad edits. Your mid-turn message has no checkpoint (restore point) of its own, so this restore reverts Claude's file edits from the whole turn, including the ones it made before your correction arrived.